**Displaying the text Claude opened**

Reviewers at a software localization agency want to see, beside each suggestion, the settings file Claude read and its length. The developer considers downloading every file separately to show it.

The response from the Claude API's code execution tool already includes that material. Claude opens files through the `text_editor_code_execution` sub-tool, with input like `{"command": "view", "path": "config.json"}`. The matching `text_editor_code_execution_tool_result` block contains:

```json
{
  "type": "text_editor_code_execution_view_result",
  "file_type": "text",
  "content": "{\n  \"setting\": \"value\",\n  \"debug\": true\n}",
  "num_lines": 4,
  "start_line": 1,
  "total_lines": 4
}
```

The review panel can render `content` directly, label it with `file_type`, and build a caption from `start_line`, `num_lines`, and `total_lines`. It should also handle the `file_not_found` error code, returned when the file doesn't exist.